The owner of a small landscaping business tracks every recurring charge in a spreadsheet. He hears that the Claude subscription he uses for quotes and client letters has been given a new name, and he has two worries: that he must sign up again, and that his monthly bill will rise.

Neither worry applies. He subscribes to Max 20x, the plan that Anthropic renamed Ultra in the Claude changelog on October 30, 2026. The announcement says, "If you're on Max 20x, you move to Ultra automatically, with no price change." He does not need to switch plans himself, because the move happens for him. The amount in his spreadsheet stays the same, and the only edit worth making is to the label, replacing Max 20x with Ultra.